**Q: Has any company rolled out the Claude for Enterprise and Claude Code bundle to a large developer team and talked about it?**

Behavox has. It is a compliance and security company that Anthropic named as an early customer in its August 20, 2025 announcement of premium seats. Artem Pikulin, Behavox's Senior Manager of Machine Learning Operations, said: "Since bundling Claude for Enterprise with Claude Code, we've rolled it out to hundreds of developers, and it has quickly become our go-to pair programmer." He added: "Its coding assistance consistently outperforms other agents, delivering superior results and value every day." The comparison with other agents is Pikulin's own assessment.